Scripts usually keep working after a turn stops in Claude Managed Agents (beta) with async tools, and the thread stays `running` while they do. Don't expect that when Anthropic's safety check is what ended the turn. In that case the server ends the thread's scripts and closes their calls, writing each result with `is_error` set to `true`. The event that reports it is a `session.error`, and it belongs to the errors that end scripts instead of counting as stops.